Doppel's email detection funnel screens every email first with fast machine learning models. Suspicious messages go on to a small LLM, which examines the content, the sender's behavior and authentication, links and attachments, and attacker infrastructure mapped in Doppel's Threat Graph. Each email receives one of four verdicts (malicious, spam, graymail or benign) with a plain-language explanation. Anthropic's case study adds that for malicious email, Doppel traces sender domains and links to their source and, where authorized, can request takedowns of related infrastructure.